**`announce()` is skipped when there is no key**

`announce()` is the function through which an MCP App widget broadcasts its election key to sibling copies in a Claude conversation, so that only the newest stays active. The basic `toolresult` listener, written in TypeScript with `@modelcontextprotocol/ext-apps`, calls it only when the result's `structuredContent`, here `sc`, has a finite `createdAt`. A `toolresult` event without a key means no announcement, and that widget remains live even after a newer copy appears.

```ts
if (sc && Number.isFinite(sc.createdAt)) {
  orderKey = sc.createdAt;
  seq = Number.isFinite(sc.seq) ? sc.seq : undefined;
  keyFinalized = true;
  announce();
}
```